By default, Claude Tag says nothing in a Slack channel shared with another company, known as a Slack Connect channel. That silence can end as a side effect of a different decision: an admin who lets Claude Tag work alongside Slack guests in a workspace or other scope also lets it answer in that scope's Slack Connect channels. The reason is that guests and Slack Connect share a single setting, `How should Claude work in channels with guests`, whose default value is `Restrict`.